**Spend Limit Increase Requests (Claude API, beta organization resource)**

Spend Limit Increase Requests is a resource in the beta organization part of the Claude API. It has four endpoints, and all of them sit under `/v1/organizations/spend_limit_increase_requests`. Two are `GET` calls that read requests (list and get), and two are `POST` calls that decide a pending request (approve and deny).

```
GET  /v1/organizations/spend_limit_increase_requests
GET  /v1/organizations/spend_limit_increase_requests/{spend_limit_increase_request_id}
POST /v1/organizations/spend_limit_increase_requests/{spend_limit_increase_request_id}/approve
POST /v1/organizations/spend_limit_increase_requests/{spend_limit_increase_request_id}/deny
```